Removing an analysis of a team's Claude usage from a Claude Enterprise organization is something an admin can do. The permission is not limited to certain reports: admins can delete any smart report. Smart reports are the reports covering a team's work with Claude, its cost at list price, session friction, and patterns worth packaging as shared skills.